`starting_at` and `ending_at` define the aggregation period of each entry returned by the Claude API's Get Activity Summaries endpoint, `GET /v1/organizations/analytics/summaries` (Claude Enterprise plan, `read:analytics` scope). `starting_at` is inclusive and `ending_at` is exclusive. Both are strings holding UTC midnight in RFC 3339 format. An entry for January 15, 2026 contains these two fields among others:

```json
{
  "starting_at": "2026-01-15T00:00:00Z",
  "ending_at": "2026-01-16T00:00:00Z"
}
```